**A code review question in a wine cellar app**

During review of a cellar-tracking app, which has Claude read bottle labels into records, a reviewer flags an apparent inconsistency. One file passes `output_format` to `.parse()`, while another passes `output_config` to `messages.create()`. She asks which spelling is the mistake.

Neither is. Both request JSON outputs, the Claude API feature that holds Claude's reply to a JSON schema. `output_format` is a convenience parameter that some SDK methods accept, `.parse()` being one example. The canonical parameter at the API level is `output_config.format`, and it is the form to use when calling `messages.create()` directly:

```
output_config: {format: {...}}
```

Since only some methods accept `output_format`, the team should not copy it from the `.parse()` call into every other call. Their internal notes can name `output_config.format` as the actual API parameter.